A company wiki relays Claude's streamed output to editors' browsers through a small proxy that recognizes a fixed list of event types. The team wants long page drafts, passed to a custom tool, to appear sooner, but fears the proxy would need to learn new events.

It would not. With or without `eager_input_streaming: true` on a tool, a Claude API stream delivers that tool's input in the same sequence:

```
content_block_start -> input_json_delta × N -> content_block_stop
```

Two things differ once the flag is set. Timing changes: the first fragment arrives immediately, and fragments are longer. The validation guarantee changes too, because the API no longer buffers and validates each parameter before sending it, so the wiki must cope with invalid JSON or leave the flag off. On Claude Opus 5.6 and Claude Sonnet 5.6, input for a tool that also sets `strict: true` is still checked and can come all at once at the end.